**`approve_each_round` and `harness_paths` compared**

`approve_each_round` and `_state.json.harness_paths` drive the two approval mechanisms in eval hill-climbing on a Claude-powered app. The first, when set, pauses every round until the user says yes to the diff and its one-line rationale; a no counts as a reverted round, and the reason goes into `change.md`. The second depends on what a patch touches. If any listed path is modified, the next run stops for `--approve-harness`, so the user must see the diff and OK it, and the round cannot run unattended.